**SSH launchers and older Claude Code versions**

An SSH host launcher is an organization's own program on the host through which SSH sessions start. For third-party (3P) deployments, Claude Desktop v19.28495.1 (2026-12-15) let sessions started this way accept a Claude Code up to ten releases older than the one that Desktop asks for. The limit has a floor: nothing older than 2.1.341 is accepted. A launcher built from Anthropic's sample must be updated to use this.